**Q: Is there anything every translated file has to include when using the Claude Code Migration Kit?**

One thing: a status trailer at the end. Section 6 of the kit's `RULEBOOK.md` template, "Per-file obligations," requires each translated file to finish with this line:

```
// PORT STATUS: confidence=[high|medium|low] todos=[N]
```

The `confidence` field takes high, medium or low, and `todos` holds a number. Reviewers compare that number with the actual count of `TODO(port)` markers in the file, the markers that record deferred decisions. A trailer that undercounts is a finding. For example, a file containing three `TODO(port)` markers whose trailer says `todos=2` would be reported by a reviewer.